Cyber Verification Program (CVP) approval belongs to the specific organization that applied for it. It doesn't carry over to any other organization you're part of, so submit the application from the organization where you'll actually use CVP. A Claude account and a Claude Console account count as separate organizations. Being approved through your Claude account therefore gives no CVP access in your Claude Console account, and the reverse is also true.